# Design note: naming a Claude Code plugin marketplace you publish

**Context.** A marketplace is the catalog through which Claude Code users install plugins. Its name decides whether Claude Code accepts it.

**Constraint 1: no variant of a reserved name.** Changing punctuation does not necessarily avoid a reserved name. Claude Code treats `claude.code.plugins` as a spelling of `claude-code-plugins` and answers `Failed to add marketplace: "claude.code.plugins" is another spelling of "claude-code-plugins", a reserved marketplace name.` For a name that would need shell quoting, the add-time text is `This marketplace's name is another spelling of "<reserved>", a reserved marketplace name. It is not exactly the reserved name it appears to be.` The remedy is a name that spells nothing reserved, added again.

Users who already registered such a name find that the entry no longer loads. `/plugin`, `claude plugin install` and `claude plugin update` warn that the entry in `known_marketplaces.json` is ignored. They clear the warning with the command it supplies, or by deleting the entry from `~/.claude/plugins/known_marketplaces.json`:

```bash
claude plugin marketplace remove claude.code.plugins
```

**Constraint 2: no impersonation.** A name that impersonates an official Anthropic marketplace makes `claude plugin marketplace add` fail with `Marketplace name impersonates an official Anthropic/Claude marketplace`.

**Recovery for an impersonating name.** The publisher renames the marketplace in `marketplace.json`. Users who did not declare it inline in a settings file wait for that rename and then run `claude plugin marketplace update <name>` instead of removing the marketplace.